To switch on every AI Companion feature at once with the Zoom Meeting SDK for Windows, an app works through the `IMeetingAICompanionController`. The example in the Zoom plugin, partner-built and hosted in Anthropic's knowledge-work-plugins repository, first confirms support with `IsTurnOnAllAICompanionsSupported()`. It next confirms that the action is possible with `CanTurnOnAllAICompanions()`. With both true, it makes a call that needs no arguments, unlike the turn-off method and its `deleteAssets` bool. That call is `TurnOnAllAICompanions()`:

```cpp
aiCtrl->TurnOnAllAICompanions();
```